# Reading the numbers: three measurements of programmatic tool calling

Programmatic tool calling is the Claude Platform feature in which Claude writes a script that calls your tools inside a code execution container (tool version `code_execution_20260120` or later). Anthropic reports three measurements from its internal evaluations on a production Claude model, and they point in different directions.

| Setting | Workload | Effect |
| --- | --- | --- |
| Project-management agent benchmark | 75 tools | Billed input tokens fell roughly 38 percent; task accuracy did not change |
| Production API traffic | `tools` array with 10 to 49 definitions | Typical token savings of 20 to 40 percent |
| τ²-bench (airline, retail, telecom) | One or two sequential calls per turn | Scores unchanged; cost roughly 8 percent higher |

The rows make sense once both sides of the trade are visible. On the cost side sits a small fixed overhead: the container has to start, and Claude has to generate a script. On the savings side are three mechanisms:

1. Results of programmatic calls stay out of Claude's context, and only the final code output enters it.
2. Intermediate work, such as filtering and aggregating, runs in code without consuming model tokens.
3. Many calls inside one code execution carry less overhead than the same calls spread over separate model turns.

As an illustration of scale, 10 direct tool calls use about 10 times the tokens of 10 programmatic calls that end in a summary. A turn with one or two sequential calls has little to batch, which matches the τ²-bench row: sequential single-call workflows do not benefit.

None of these figures is a guarantee, because actual savings vary with workload shape. A team that cannot tell which row resembles its traffic should compare billed input tokens with and without `allowed_callers` on a representative sample before a broad rollout.